Getting a pre-read, identifying who will attend and generally preparing ahead of a meeting are requests that the Endgame plugin for Claude routes to a dedicated skill. The skill serves go-to-market (GTM) users heading into a renewal, implementation or internal account meeting, or a meeting with a customer, prospect or partner. In the plugin's list of skills it appears as meeting-prep.